**Is there a folder where a Claude Code plugin can keep a virtual environment or cache so it's still there after an update? And do I create it myself?**

Use `${CLAUDE_PLUGIN_DATA}`. This path variable names a directory that persists across plugin updates, and it is intended for things like `node_modules`, virtual environments and caches.

On disk it resolves to `~/.claude/plugins/data/<id>/`, where `<id>` comes from the plugin identifier. You don't need to make the directory, because it is created the first time it's referenced.

Avoid `${CLAUDE_PLUGIN_ROOT}` for this purpose. That variable is the install directory, and its path changes whenever the plugin updates.